Onboarding notes for a coworking-space app need one command that gives the front-desk agent access to a protected ticket tool. The draft feeds the settings in on standard input and names a single beta.

Both choices need changing. In self-hosted Claude Managed Agents, the `ant` CLI creates a `wag` credential, which lets the server obtain an OAuth token for the agent through a workload authorization grant (beta):

```bash
ant beta:vaults:credentials create \
  --vault-id vlt_011CZkZDLs7fYzm3hXhGLUvx \
  --display-name Tickets \
  --beta managed-agents-2026-04-01,self-hosted-2026-12-01 \
  --auth '{type: wag, mcp_server_url: "https://mcp.example.com/tickets", scope: "tickets:read"}'
```

The `auth` value goes in the `--auth` flag, since some `ant` releases discard `scope` from standard input without reporting an error. The `--beta` flag replaces the default beta instead of adding to it, so the command lists `managed-agents-2026-04-01` along with `self-hosted-2026-12-01`.